A spend limit on the default workspace of a Claude Platform organization might not count or stop some of the usage in that workspace. The affected usage includes activity from the Claude Console (such as playground) and from Claude Managed Agents sessions. Claude Code or Claude Desktop usage is included too, when a member signs in with a Claude Console account and uses the default workspace. All of it falls under the organization's spend limit.